**Q: User's plugin is too old for my command. Then what?**

The command reports an error and stops. In the version-checking template from the marketplace guide of the plugin-dev plugin's command-development skill for Claude Code, the command detects the plugin version from plugin.json and compares it with the required minimum, which is 2.0.0 in the example. If the installed version is lower, it shows an incompatible-version error with both the required and current versions, tells the user to run `/plugin update plugin-name`, and exits. Otherwise it prints "✓ Version compatible" and continues.

```markdown
  ❌ ERROR: Incompatible plugin version

  This command requires plugin version >= 2.0.0
  Current version: $PLUGIN_VERSION

  Update plugin:
    /plugin update plugin-name

  Exit.
```